A newly promoted product lead has been asked to produce his first analysis of rival products and does not know what order to do things in. The competitive-brief skill, part of the product-management plugin in Anthropic's anthropics/knowledge-work-plugins repository, lays out a four-step workflow for Claude.

Step one scopes the analysis by asking the user about the competitors, the focus and the decision at stake. Step two is research, done through web search and through a knowledge base or chat tool if one is connected. Step three generates the brief, which runs from a competitor overview to strategic implications. Step four is follow-up, where Claude asks whether to go deeper on any section and offers further documents such as a one-page summary for executives. He starts the sequence by typing `/competitive-brief` with a competitor or feature area.